To save a machine, Marcus thought about squeezing a traffic gateway onto the same VM as one of his team's self-hosted Claude Code runners, and letting the cloud hand it whatever address was free.

Neither shortcut suits the self-hosted Agent Proxy, the public beta component through which runners' sessions reach allowed hosts. The proxy should run alone on its own Linux VM, kept away from runners and their sessions. Marcus therefore provisions a separate machine, x86-64 or 64-bit Arm, and allows SSH to it only from the network he connects from.

He also picks a fixed address for runners to connect to. The runners' egress rule, which limits their outbound traffic to the proxy, names that address, and so do their hosts entries. An address chosen once and kept stable keeps those entries pointing at the proxy.